# Sign-offs in Claude for Outlook drafts

Claude for Outlook usually closes a draft with the sign-off recorded in the user's style guide, the description of their writing that Claude builds from sent mail. With no guide, or one that is silent on sign-offs, the draft usually ends with a short closing and the user's first name. This holds even if Outlook adds a signature below. When the guide says the user doesn't sign off, Claude adds none. Telling Claude is how to change the ending. The add-in serves Pro, Max, Team, and Enterprise plans and third-party platforms, not Free.